Carta Law clients are one of the groups served by the Carta integration for Claude. According to the Carta listing on the Claude marketplace, these clients can ask about their legal work and get answers that draw on two things: live matter data, and information extracted from executed documents. The listing states this capability for Carta Law clients specifically.